`refusing to apply` is a message that the `ant` CLI's `ant apply` command can print. It means that a resource was changed or archived in the Console. For the Slack × Claude Managed Agents quickstart in anthropics/claude-quickstarts, the CLAUDE.md project instructions tell Claude how to respond: show the user the reason first, before reaching for the `--force` flag.